**Work began on Monday, the label arrived on Thursday**

Three days of usage in a claude.ai project happened before anyone set `team` to `research`. Those days won't appear under `research` in Claude Enterprise reports. The same kind of loss follows if the label is later removed for a while, because restoring it doesn't reclassify what occurred in between. Usage counts toward whatever value the project had at the time, and with no value it remains untagged. This is how project tags behave, and it's why they should be set, for example through the beta Admin API, ahead of a project's first work.